Some trial runs of a two-model coding agent for a karaoke-queue app finished without the stronger model ever answering, and the developer cannot decide whether to score them.

In an advisor pairing, where an executor model consults an advisor model, the advisor can be turned away under load, and a consult can time out. Anthropic met both cases on its internal agentic-coding benchmark, September 19 to 20, 2026, with a Claude Opus 5.5 executor at `high` effort and the released Claude Fable 5.1 as advisor. At five attempts per task, and with one task lost to a failed setup check, 1,845 attempts were scored. The 279 attempts in which the advisor was turned away were re-run. Attempts with timed-out consults were kept.

The pairing's 90.1% thus includes timeouts but not those turned-away attempts. For a comparable number, the developer logs the two cases separately and applies the same rule.